A terminal and a browser page call for different handling of the same streamed Claude reply. The page risks updating its DOM excessively if it renders every chunk, so a web UI can buffer a few tokens and render them together. The terminal should show text right away, which means flushing output as it comes. In TypeScript the call for that immediate display is `process.stdout.write()`, used here on a stream from the Anthropic SDK's `client.messages.stream()`:

```typescript
for await (const event of stream) {
  if (
    event.type === "content_block_delta" &&
    event.delta.type === "text_delta"
  ) {
    process.stdout.write(event.delta.text);
  }
}
```